**Finding the ID of a project you want to tag**

Before tagging a claude.ai project from your own system, work out which kind it is, because that decides where its ID is found. Projects in the new projects experience show the ID in their claude.ai URL. Classic projects need a CSV export in claude.ai, the Analytics API or the Compliance API. This separate lookup is needed because the beta Admin API project tag endpoints for Claude Enterprise offer no list of projects.